Dmitri, a bioinformatician, has a Claude skill that summarizes sequencing quality reports. He wants a checklist for judging its output, and his first impulse is to have Claude generate the whole checklist for him.

The Claude Academy course AI Fluency for Scientists (beta) advises the opposite order. Such a checklist is called an eval, a reusable way to tell whether a skill did a good job, and Dmitri should write the first version himself because he knows what good looks like in his work. The starting point is small: three attributes of a good output from the skill, each followed by a line that says what passing looks like. Only after those six lines exist does he bring in Claude, and he uses it to make the eval sharper.